Code that asks Claude Platform to generate, improve, or templatize a prompt through an experimental endpoint gets an error after those endpoints are removed. Retirement was set for August 17, 2026, together with the Claude Console's legacy Workbench. The affected paths, known as the experimental prompt tools APIs, are `/v1/experimental/generate_prompt`, `/v1/experimental/improve_prompt`, and `/v1/experimental/templatize_prompt`.